**Decision guide: an individual Claude for Teachers account or a district organization?**

Claude for Teachers, Anthropic's free offering for verified US K-12 educators, comes in two forms. These questions separate them.

**Who should accept the terms?** An individual educator verifies with a school email and accepts the K-12 terms alone. When an authorized administrator sets up a free Claude Enterprise organization instead, the school or district accepts the terms and the data processing agreement once for all members.

**Does someone need to manage other people?** If so, choose the organization. An individual account sits on the Claude for Teachers plan, a free Claude for Teams plan for verified educators, and several Team plan features are switched off there: billing and seat purchasing, member invitations and management, roles and permissions, SSO (single sign-on) and domain capture, spend controls, usage credits, and premium seats.

**How should teachers sign in?** Members of a district organization use their district login through single sign-on and don't create accounts of their own. The district owns and manages that organization. After the district verifies its email domain, nobody can create a new personal Claude account with a district email address.

**Is the institution public?** Public schools, districts and charter schools also accept the US K-12 Public Sector Addendum, which adapts the terms for public entities. It doesn't apply to individual teacher accounts, and it leaves the handling of student data unchanged.

**Is more usage the goal?** Usage doesn't distinguish the two. District members receive the same rolling five-hour and weekly limits as an individual account, and those limits are higher than a standard free account's.